**Active MCP tunnels and connectivity**

Active MCP tunnels are capped at 10 per organization on Claude Platform, where the feature is in research preview. A newly created tunnel carries no connectivity by itself. Two conditions have to be met first: your tunnel stack, the software running in your network, dials in with the tunnel token, and a CA (certificate authority) certificate is registered on the tunnel.